To see which certificates are registered against a tunnel from within a Terraform configuration, read the `items` attribute list of a data source supplied by the Anthropic Terraform provider. That list is read-only: the provider fills it in, and the configuration only refers to it. The data source that produces it is named `anthropic_beta_tunnel_certificates`, and it belongs to a provider that is still in public beta.

```hcl
data "anthropic_beta_tunnel_certificates" "certs" {
  tunnel_id = "tnl_..."
}

output "certificates" {
  value = data.anthropic_beta_tunnel_certificates.certs.items
}
```